**Troubleshooting listeners in the email-agent demo**

These entries cover the TypeScript listeners of the email-agent demo in anthropics/claude-agent-sdk-demos. A listener is a file that exports a `config` naming an event and a `handler` that receives the event's data along with a `ListenerContext`.

**A label listener cannot find the subject or sender.** Check whether the handler was copied from an `email_received` listener and types its first parameter as `Email`. The `email_labeled` event, which fires when a label is added to an email, passes `{ email: Email, label: string }`. The message sits one level down at `data.email`, and the label that was added is `data.label`. The handler of the demo's `workflow_router` listener ("Workflow Automation Router") shows the working shape:

```typescript
export async function handler(
  data: { email: Email, label: string },
  context: ListenerContext
): Promise<void> {
  if (data.label === "action-required") {
    await context.starEmail(data.email.messageId);
    await context.notify(`Action needed: ${data.email.subject}`, {
      priority: "high"
    });
  }
}
```

**It is unclear what to pass to `starEmail`.** The method is declared as `starEmail(emailId: string)`, while the `Email` type has no field called `emailId`. The demo's listeners supply the message's `messageId`. That is `email.messageId` when the handler holds an `Email` directly, and `data.email.messageId` in a label handler.

**There is nowhere in the config to put a cron expression.** This is expected for a `scheduled_time` listener. The listener's `ListenerConfig` declares the event type, and the scheduler implementation handles the schedule. The "Daily Morning Summary" example, for instance, is meant to be given `"0 9 * * *"` in the scheduler configuration.